Once an eval of a Claude application has finished, its owner needs a readable view of the scores for each case. The claude-api skill's build-eval workflow rules out two ways of providing that view: presenting the raw JSON results, and writing an HTML index by hand. Instead, a report builder that belongs to the skill runs under `node` or `bun`, reads the results, and produces the page to hand over. That generated page is `report.html`.